A construction-bid estimator splits work among agents for concrete, steel and electrical costs. To draw arrows showing who told whom what, the developer asked every agent to begin its notes with "From:" and "To:" lines, which clutters the output and gives the diagram only free text to parse.

Multiagent sessions in Claude Managed Agents already record the routing of cross-thread messages. Two events carry it:

- `agent.thread_message_sent` includes `to_session_thread_id`, the thread that the message is addressed to.
- `agent.thread_message_received` includes `from_session_thread_id`, the thread that the message came from.

The field name differs by event type, so the handler should read the destination on sent events and the origin on received events. With those ids, the diagram can draw each arrow from structured data, and the header instruction can be dropped from the prompts. New subagent threads, the boxes in the diagram, are announced by `session.thread_created`.